`old_str` and `new_str` are the inputs that accompany `path` in the `str_replace` command of the Claude API's text editor tool (`text_editor_20250728`). The application looks for `old_str` in the file and replaces exactly one occurrence with `new_str`. Zero matches is an error, and so is more than one match. A `tool_use.input` for the command looks like this:

```json
{"command": "str_replace", "path": "app/config.py", "old_str": "retries = 2", "new_str": "retries = 5"}
```